"Centralized" is a customization posture in Claude Enterprise, one of three common rules for who creates and spreads skills and plugins. Skill sharing is off, Publishing is set to "Off", and skills are distributed by Owner provisioning only, where an Owner uploads a skill for every member. A staffed team builds and vets everything, and members install from what is published to the organization. Everything in use meets the organization's standards, and the trade is slower spread.